**Getting ready for tomorrow's customer call**

Tomás sells logistics services and has a call at ten with three people he has never met. His usual routine is an hour of rereading account notes, looking up each attendee, and scribbling talking points on a pad.

The `/call-prep` skill in the Sales plugin for Claude Cowork is made for this. It prepares for a sales call with account context, attendee research and a suggested agenda, which are the three things Tomás assembles by hand.

He adds the Sales plugin and runs `/call-prep` in Cowork. It is a different skill from `/pipeline-review` in the same plugin, which analyzes pipeline health across deals. In an organization where an admin manages plugins, the Sales plugin might not be available to him yet.